Keeping only the `tool_use` block from Claude's reply and discarding the rest is the wrong way to continue a Messages API tool loop. The assistant message that precedes the next `tool_result` has to carry the entire response, including any thinking blocks. This Python SDK fragment passes all of `response.content`, the previous reply's blocks:

```python
{"role": "assistant", "content": response.content}
```

The rule applies at each step under interleaved thinking, where Claude can reason after every tool result.